`Cross-matter context` is a setting in the practice-level CLAUDE.md of the privacy-legal plugin, part of Anthropic's claude-for-legal repository. The plugin's matter-workspace skill, which keeps each client or engagement in its own workspace, tells Claude never to read across matters unless this setting is `on`. The same skill adds a second safeguard for any change it makes: Claude is to show the user what changed and confirm before writing.